Membership of a Slack group DM can stop Claude Tag from answering there. This usually happens when Slack Connect brings in a person from a different company, or when the company runs Slack Enterprise Grid and the participants have no workspace in common. Taking the question to a channel or to a one-to-one DM with Claude resolves it. In these cases Claude posts "Group DMs aren't supported yet. Try a channel or a 1:1 DM instead."